**Which jobs were set up in March?**

An operations lead at a catering firm asks Mei for a list of the agent jobs her team created during March. Mei's first idea is to fetch everything and compare timestamps in a notebook.

She can ask the Claude API for the date range directly. In the Managed Agents beta, `GET /v1/deployments` takes two optional date-time query parameters: `created_at[gte]` returns deployments created at or after the given time, and `created_at[lte]` returns those created at or before it.

```bash
curl -G https://api.anthropic.com/v1/deployments \
    --data-urlencode 'created_at[gte]=2026-03-01T00:00:00Z' \
    --data-urlencode 'created_at[lte]=2026-03-31T23:59:59Z' \
    -H 'anthropic-version: 2026-10-21' \
    -H 'anthropic-beta: managed-agents-2026-04-01' \
    -H "Authorization: Bearer $ANTHROPIC_API_KEY"
```

Both bounds are inclusive. A deployment created at exactly `2026-03-01T00:00:00Z` is therefore part of the result. Since each parameter is optional, Mei can also send just one for an open-ended range.